`clear_tool_uses_20250919` clears old tool results when it is set as a strategy type in `context_management.edits`. Adding the optional `clear_tool_inputs: true` extends the clearing to the parameters of the `tool_use` blocks. Its counterpart, `clear_thinking_20251015`, clears thinking blocks instead. Both belong to context editing, the Claude API beta (`context-management-2025-06-27`, called via `client.beta.messages.*`) that prunes a long-running agent's transcript.